Anthropic's Claude Code, Level 2 workshop teaches participants to put recurring work on a schedule, in a step called "Have it done before you log on." With the schedule in place, Claude Code triages new issues overnight and opens draft pull requests for the small ones. The work is waiting when the user logs on.